**Which Claude models work with structured outputs?**

*Need the model IDs that can return schema-constrained JSON.*

Structured outputs (responses that follow a JSON Schema you provide) is supported on twenty Claude models. Grouped by family, they are:

- **Fable:** `claude-fable-5-2`, `claude-fable-5-1`, `claude-fable-5`
- **Mythos:** `claude-mythos-5-2`, `claude-mythos-5-1`, `claude-mythos-5`, `claude-mythos-preview`
- **Opus:** `claude-opus-5-6`, `claude-opus-5-5`, `claude-opus-5`, `claude-opus-4-8`, `claude-opus-4-7`, `claude-opus-4-6`, `claude-opus-4-5-20251101`
- **Sonnet:** `claude-sonnet-5-6`, `claude-sonnet-5-5`, `claude-sonnet-5`, `claude-sonnet-4-6`
- **Haiku:** `claude-haiku-5-5`, `claude-haiku-4-5-20251001`

Two of the IDs carry a date suffix, `claude-opus-4-5-20251101` and `claude-haiku-4-5-20251001`, so copy those in full. Support on a model doesn't mean identical schema rules everywhere, since some rules and limits differ on Claude 5.5 and earlier models.